**In what order do the calls on `SessionCreateParams` go? I can't tell which settings belong before `.build()` and which come later.**

For a Claude Managed Agents session in the Anthropic Rust SDK (a beta API under `client.beta()`), the chain has two halves. `.agent(...)` and `.environment_id(...)` are set on the builder, ahead of `.build()`. Further settings such as `.async_tools(...)` and `.budget(...)` are chained onto the resulting `SessionCreateParams`, after `.build()`.

```rust
let cap = BetaMonetaryAmount::builder().amount("500").currency(BetaCurrency::Usd).build();
let params = SessionCreateParams::builder()
    .agent(&agent_id)
    .environment_id(&environment_id)
    .build()
    .async_tools(BetaManagedAgentsSessionAsyncToolsParams::enabled())
    .budget(BetaManagedAgentsBudget::limit(cap));
```

The amount is in cents, so `"500"` here is $5. All of this still happens before `client.beta().sessions().create(params)`, which matters for the budget: it can't be added once the session exists.